`response.Usage` is where the Claude C# SDK reports the numbers that confirm whether prompt caching is working. Two of its properties matter for this check: `CacheCreationInputTokens` and `CacheReadInputTokens`. Read both from the response of a request that uses `CacheControl` in order to verify cache hits.

```csharp
var response = await client.Messages.Create(parameters);
Console.WriteLine(response.Usage.CacheCreationInputTokens);
Console.WriteLine(response.Usage.CacheReadInputTokens);
```